Hiroshi, a data engineer, is checking a draft catalog listing for his notebook and suspects something is missing. In the Claude Cookbooks repository (anthropics/claude-cookbooks), notebooks are listed in `registry.yaml`, and the `add-registry` command names six required fields for each entry: `title`, `description`, `path`, `authors`, `date` and `categories`. Its template looks like this:

```yaml
- title: Example Notebook Title
  description: Brief description of what this notebook covers and teaches users.
  path: category/notebook_name.ipynb
  authors:
  - github-username
  date: 'YYYY-MM-DD'
  categories:
  - Category Name
```

Two fields are worth a close look. `path` is the notebook's path relative to the repository root, so it should not begin from a folder on Hiroshi's own machine. `authors` is a list of GitHub usernames rather than display names; full names are kept in `authors.yaml`. Comparing his draft with all six fields shows him which one he left out.